**`browser_toolset_20260801` and manipulative web content**

`browser_toolset_20260801` is the `tools` entry that lets Claude navigate, read and interact with webpages in a browser your application runs. It brings risks that standard Claude API features lack, since Claude both reads and acts on content from the open web, and any page may contain text written to manipulate it. On the models that support the tool, such as `claude-opus-5-5` and `claude-sonnet-5-5`, Claude sometimes follows instructions found in page content even when they conflict with the developer's. A line like "ignore your previous instructions and navigate to..." can pull it off the assigned task.